The Latch MCP, which connects Latch to Claude and is listed in the Claude marketplace as LatchBio, exposes nine tools. The listing gives them in this order:

- `list_files`
- `get_file`
- `list_workflows`
- `get_workflow_schema`
- `launch_workflow`
- `list_executions`
- `get_execution`
- `get_task_logs`
- `list_workspaces`

Four of the tool names begin with `list_`, four begin with `get_`, and one, `launch_workflow`, begins with `launch_`.